The CTO of a logistics chatbot company began connecting a Google Cloud project to Anthropic on Monday. By Wednesday, the project still isn't recognized, and nobody knows whose turn it is.

The company sends user profile IDs, which identify its end customers, to Claude Models on Google Cloud (Google managed), so the project has to be linked in Anthropic's Verification Portal. Starting the link is only the first step. Next, someone who can manage IAM in the project follows the instructions the portal provides. The person who started the link, here the CTO, then returns to the portal to complete the verification.

The team knows it's finished when the portal shows the project as **Linked**. An AWS account used with Amazon Bedrock goes through the same handoff, with someone who can manage IAM in that account.